The answer is a single word, "vegan" or "not vegan", yet a grocery-scanning app waits noticeably for it. The developer, who calls the Claude API with thinking on, timed the request and can't see how one word takes that long.

The visible word is only part of what the model wrote. A Claude model generates output one token at a time, and thinking tokens, the reasoning written before the answer, count toward the time to finish just as visible text does. Every token the model doesn't write, thinking included, comes off the wait.

So the thing to shrink is total output. One candidate is a lower effort level, since effort sets how many tokens go to thinking, text and tool calls, in proportions that differ by model. That trades some capability for fewer tokens, so the developer checks it on the app's eval, its set of test labels.